To find where the service URL, OAuth redirect URI, service account and database info are exposed in the Claude Gateway Terraform (Cloud Run) example of anthropics/claude-code, look in `outputs.tf`. Every input is declared in `variables.tf`, whose defaults match the ones `setup.sh` uses. Resources are defined in `main.tf`, and the provider pins for google and random sit in `versions.tf`. A user's own values go in `terraform.tfvars`, which is created by copying `terraform.tfvars.example` and editing the copy:

```bash
cp terraform.tfvars.example terraform.tfvars
```